**Context editing and the missing warning: a migration check**

Context editing, a beta feature, can clear old tool results from a conversation. How the model learns of the clearing depends on its version. Claude Sonnet 5.5 receives a warning first, and Claude Sonnet 5.6 receives none. The difference produces no API error, so it has to be looked for deliberately. When moving an agent to Claude Sonnet 5.6, verify that it saves the tool results it needs in time, before they are cleared.